To save setup time, a platform engineer at a video game studio plans to let his checking agent continue in the same session as the agent that found the bugs. He wonders whether the shared context will help.

Anthropic's guide "Using LLMs to secure source code" recommends against it. The verifier agent, which confirms whether findings are exploitable, should be independent of the discovery agent that produced them. It should run in a fresh container with no shared filesystem or conversation history, because a verifier exposed to the finder's reasoning may simply agree instead of testing the claim.

The verifier receives two things only: the proof of concept or written finding, and the codebase. With those it can search for mitigations the finder missed, such as upstream validation, auth gates, type constraints or unreachable code.